# Choosing sign-in keys for Claude Desktop and an LLM gateway

Claude Desktop's managed configuration has several similar-looking values for gateway sign-in. Use this guide when users should authenticate through an identity provider such as Microsoft Entra ID or Okta and you need to decide what to write.

**Some devices run a version earlier than 2.7032.0.** Set `inferenceCredentialKind` to `interactive` and supply `inferenceGatewayOidc`, the key that holds the provider's issuer and client ID. Both are needed to turn on single sign-on. Stay with this form until the whole fleet is on Claude Desktop 2.7032.0 or later.

**Every device runs 2.7032.0 or later.** You can write the equivalent form, `inferenceCredentialKind: "external-idp"`, together with `inferenceIdpOidc` and `inferenceIdpAuthFlow`. This is the **Identity provider sign-in (OIDC)** credential kind, and Amazon Bedrock identity provider sign-in uses the same keys. The `interactive` form keeps working, so switching is optional.

**You are tempted to set `interactive` by itself.** That isn't a shorter way to get identity-provider single sign-on. When `inferenceGatewayOidc` is absent, `interactive` chooses a different mode where the gateway acts as the authorization server.

**You want the OS identity broker rather than the browser.** The key `inferenceGatewayOidcAuthFlow` can route the sign-in through the broker. Microsoft Entra tenants in GCC High or DoD are an exception, because they sign in through the system browser and not the broker.

**You inherited a profile with `inferenceGatewayAuthScheme: "sso"`.** That value is deprecated. Write `inferenceCredentialKind: "interactive"` in its place, and confirm that `inferenceGatewayOidc` is present.

| Credential kind | Companion key | Result |
|---|---|---|
| `interactive` | `inferenceGatewayOidc` | Single sign-on through your identity provider |
| `interactive` | none | Gateway is the authorization server |
| `external-idp` | `inferenceIdpOidc`, `inferenceIdpAuthFlow` | Equivalent to the first row |